# Decision guide: which docket to rely on when using the ip-legal portfolio skill

The portfolio skill of the IP Counsel plugin (`ip-legal`) in Anthropic's claude-for-legal repository tracks deadlines from what it is told. How far its register can be relied on depends on the user's setup.

**Is an IP management system (IPMS) connected through MCP?** The skill says it works much better this way, naming Anaqua, Clarivate IPfolio, AppColl, Patrix, Alt Legal and FoundationIP. A connected IPMS brings the full docket, maintenance fee schedules and incoming correspondence into one place. If the register is empty, the skill offers to pull the portfolio from that system and initialise the register.

**Is there an IPMS at all, connected or not?** Where a user runs Anaqua, CPA Global, Clarivate, Alt Legal or another such system, its docket is authoritative for their assets. The tracker is for organizing and surfacing that data, not for replacing it. Claude is told not to let the user treat the register as the system of record unless the IPMS is sync-integrated.

**Is a direct USPTO link wanted?** A connection by customer number is not currently available as an MCP. It is on the wish list in `CONNECTORS.md`.

**Neither connection?** The user can paste a docket or upload a spreadsheet.

**On every branch, verify.** Computed deadlines are reference only and rest on public requirements as of the skill's build date. Claude is instructed to end every output by directing a check before filing or paying, against USPTO TSDR / Patent Center, WIPO Madrid Monitor / Patentscope, EUIPO eSearch, UKIPO online records or the relevant national registry. In the skill's words, "A docketed-but-wrong deadline is worse than an undocketed one: it creates false confidence." It asks for particular care with "no deadline soon" results.